Picture an environment in Claude Managed Agents passing through its life with beta webhooks subscribed. Creating it yields `environment.created`. An update that alters a field yields `environment.updated`, but resubmitting identical values yields nothing. The first archival yields `environment.archived` and a second yields nothing. Deleting the archived environment afterward still yields `environment.deleted`. Throughout, the environment's work items never emit a webhook event.